`config_file_invalid` is a value of `startup_failure_reason`, the TypeScript Agent SDK result field that says why Claude Code refused to start. It means `~/.claude.json` isn't valid JSON. Claude Code leaves the file unchanged, so a retry fails the same way until someone repairs the file. The value requires TypeScript Agent SDK v0.3.318 or later and Claude Code v2.1.318 or later.